**I'm writing a regex to validate Claude model IDs for Agent Platform. Should it allow `@`?**

Yes. Five IDs on Claude Models on Google Cloud (Google managed) end with `@` followed by a date:

| Model | ID | Deprecated |
| --- | --- | --- |
| Claude Haiku 4.5 | `claude-haiku-4-5@20251001` | No |
| Claude Opus 4.5 | `claude-opus-4-5@20251101` | Yes |
| Claude Opus 4.1 | `claude-opus-4-1@20250805` | Yes |
| Claude Opus 4 | `claude-opus-4@20250514` | Yes |
| Claude Sonnet 4 | `claude-sonnet-4@20250514` | Yes |

Claude Opus 4 and Claude Sonnet 4 share the same date, `20250514`. Treat the suffix as optional in your pattern, because other IDs, such as `claude-sonnet-4-6`, have no date. Of the five dated models, only Claude Haiku 4.5 isn't deprecated.